**Experienced with the Messages API, first time publishing a custom Skill. What upload formats exist, and how are files named on the other end?**

There are three routes into your Claude API workspace. You can send the bundle as a zip archive. You can send individual file objects, which are identified by the file name you attach: the `;filename=` suffix in cURL, or the file name arguments in the SDKs. Or you can hand over a whole directory with a helper, namely `files_from_dir()` in the Python SDK, `Upload::from_dir()` in the Rust SDK, or `ant apply` in the CLI. The Python helper is used like this:

```python
from anthropic.lib import files_from_dir

files = files_from_dir("financial_skill")
```

Every route needs a `SKILL.md` in the bundle.